**Q: What's the quickest curl command to see my scheduled Zoom meetings?**

The meeting-lifecycle example in the rest-api skill of the partner-built Zoom plugin (in the anthropics/knowledge-work-plugins repository) does it with a single GET request:

```bash
curl "https://api.zoom.us/v2/users/me/meetings?type=scheduled&page_size=30" \
  -H "Authorization: Bearer ACCESS_TOKEN"
```

Two query parameters shape the result: `type=scheduled` asks for future meetings, and `page_size=30` sets the page size. The only header is `Authorization: Bearer ACCESS_TOKEN`, where you substitute your own token. As prerequisites, the example lists a Server-to-Server OAuth token, the `meeting:write` and `meeting:read` scopes at minimum, and the base URL `https://api.zoom.us/v2`.